**Q: I assumed `/claude-api cost-optimize` would run unattended and hand me a finished audit. Why does it keep asking me things?**

That is intended. The `prompt-audit` subcommand, which reviews only prompts, skills and tool descriptions, differs here: the `/claude-api cost-optimize` workflow is interactive by design and is not expected to complete in a single shot. Two situations bring it back to you. One is missing context for a cost lever, where it asks you and does not assume an answer. The other is any step that would spend real money, such as running your eval against the Claude API to measure a baseline. Expect to work through those points together as the audit proceeds.